**Worked example: adding OAuth with Feature Dev**

A developer wants to add sign-in through OAuth to an existing application and has installed Feature Dev, a Claude marketplace plugin whose listing recorded 256,017 installs. The session begins with the slash command and a short description, the same example the listing gives:

```
/feature-dev Add user authentication with OAuth
```

Had the developer typed only `/feature-dev`, the guided workflow would have started all the same.

The plugin does not open by writing authentication code. It begins with discovery and moves to codebase exploration, the kind of work handled by the `code-explorer` agent. That agent follows execution paths through the application and maps its architecture layers, with the aim of understanding the patterns the project already uses.

Clarifying questions come third. Here the plugin pins down the requirements for the feature before a design is chosen. The fourth phase, architecture design, is the area of the `code-architect` agent, which presents several ways the authentication feature could be implemented and makes the trade-offs among them clear.

Only at phase five does implementation happen. Phase six is quality review, matching the role of the `code-reviewer` agent: it checks for bugs, security issues and departures from conventions, and scores each finding by confidence. The seventh phase closes the session with a final summary.